`Show unused connectors` is a row at the bottom of the claude.ai section in Claude Code's `/mcp` panel. Behind it sit the claude.ai connectors (MCP servers added in claude.ai) that you have never signed in to, collapsed so that a list provisioned by your organization doesn't take over the panel. Selecting the row expands them. Any connector you have signed in to at some point remains in view, including one that currently needs re-authentication.